A newly hired chief of staff at a nonprofit finds that the reasoning behind most decisions was only ever spoken aloud in meetings. She asks where that kind of knowledge could be kept so that teams can draw on it.

Anthropic's case study on Otter, an AI Meeting Assistant that uses Claude, describes Otter as the living knowledge hub for all of an organization's meetings. It does this in two ways: by continuously capturing critical context across teams, and by actively syncing real-time conversation insights to key business systems. The case study says this helps organizations stay current, learn from live interactions and make better-informed decisions.

Richard Tasker, Director of Product Management at Otter, put it this way: "Our institutional knowledge, our spoken knowledge, is inside of Otter."